clarity-content-insight-depth is a skill in the Clarity Insights Skills - Automations.app plugin, which is listed on the Claude marketplace. It works from aggregate Content Insights in Microsoft Clarity and interprets article and content reading metrics, headline abandonment and browsing patterns. The stated aim of that interpretation is to improve educational or editorial pages.